Priya owns the booking product at a chain of physiotherapy clinics. She has just approved a written description of a rescheduling feature, and her usual next step would be a week of drafting the specification herself.

Claude Academy's AI-native SDLC playbook gives that drafting to Claude in its requirements and design play. The approved description lives in a file called intent.md. Once Priya approves it, Claude takes the file and produces spec.md, a requirements and design spec. The work is guided by the organization's skills, which are its brand, security, compliance and UX policies written in a form Claude can apply.

Priya still has a job, but it is reviewing the spec, not writing it. The result she is after is a document the engineering team can plan against, with areas of concern flagged.